`Model` is set twice in a Go request for the Claude API's beta advisor tool. On `anthropic.BetaMessageNewParams` it selects the executor; on `anthropic.BetaAdvisorTool20260301Param` it selects the advisor.

```go
anthropic.BetaMessageNewParams{
    Model:     "claude-sonnet-5-6", // executor
    MaxTokens: 4096,
    Tools: []anthropic.BetaToolUnionParam{
        {OfAdvisorTool20260301: &anthropic.BetaAdvisorTool20260301Param{
            Model: "claude-opus-5-6", // advisor
        }},
    },
    Messages: []anthropic.BetaMessageParam{ /* ... */ },
    Betas:    []anthropic.AnthropicBeta{anthropic.AnthropicBetaAdvisorTool2026_03_01},
}
```

The API returns 400 unless the advisor is >= the executor.